**Update and Archive Federation Rule (Anthropic beta Organization API)**

Update Federation Rule changes an existing federation rule, and Archive Federation Rule archives one. Both belong to Anthropic's beta Organization API and use `POST` with the rule's ID in the path:

```
POST /v1/organizations/federation_rules/{federation_rule_id}
POST /v1/organizations/federation_rules/{federation_rule_id}/archive
```

An OAuth access token with the `org:admin` scope is required for each, and Admin API keys are not accepted.